Zero data retention eligibility (restricted for Covered Models) and HIPAA eligibility are stated for Claude's persistent memory files with a specific scope. A developer checking which calls they cover will find a single applicable endpoint listed, the Messages API path `/v1/messages`, when the request uses the tool named `memory`. That tool is Claude Platform's memory tool, which carries information across conversations through files held in storage that the developer controls.